**Q: I thought I had to bring my own protocol template to use Anthropic's clinical trial protocol skill. I don't have one. Am I stuck?**

You are not stuck, because the custom template is optional. In Step 2.5 of the Clinical Trial Initialization Skill, part of the clinical-trial-protocol skill in the anthropics/healthcare repository, Claude asks whether you have a custom protocol template for the project. Someone with a template file in .md format can drag and drop it into the chat. Anyone else can type 'skip'. If you type 'skip' or simply provide nothing, the workflow continues without a custom template and uses the default templates in the `assets/` directory.